Support that is hyper-personalized and available on demand, "even at 2AM on Christmas morning," is what one executive predicted everyone will have. He expected that businesses could afford white-glove treatment for every customer, and he called the change positive for human agents, who can leave repetitive questions for relationship building and complex problems needing empathy and nuanced understanding. This forecast came from Decagon CTO Ashwin Sreenivas in Anthropic's case study on Decagon's use of Claude.